Tired of making the same edit in two nearly identical classes, a senior engineer who likes refactoring proposes to merge the stable and beta versions in the Anthropic C# SDK under one common parent class. Is that the cleanup the maintainers want?

The goal fits, but the method doesn't. CLAUDE.md in `anthropics/anthropic-sdk-csharp` says that sharing the logic through an internal helper beats maintaining parallel copies. Its example is `StreamedToolInput`, which does this for the aggregators (`MessageContentAggregator` and `BetaMessageContentAggregator`). The stable and beta public API types themselves, however, stay separate, with no shared base types and no unified models, so that the two surfaces can evolve independently. The engineer should move the duplicated logic into an internal helper that both classes call and leave the two public types distinct and without a common base.